**Worked example: one request with the Claude Platform's advisor tool**

Suppose an agent is given a research task along with web search and code execution tools. The developer also declares Anthropic's advisor tool, following the pattern in Anthropic's example, where the request's `model` is the executor that does the work and the tool's `model` is the advisor that guides it:

```python
response = client.messages.create(
    model="claude-sonnet-4-6",  # executor
    tools=[
        {
            "type": "advisor_20260301",
            "name": "advisor",
            "model": "claude-opus-4-6",
            "max_uses": 3,
        },
        # ... your other tools
    ],
    messages=[...]
)
```

As executor, Sonnet 4.6 starts on the task. It calls tools, reads what comes back and iterates. Searching, running code and consulting Opus can all happen in the same loop, since the advisor is simply one more entry in the `tools` array.

Partway through, Sonnet 4.6 may hit a decision it can't reasonably solve. Whether and when to invoke the advisor is the executor's choice. If it does, the tool runs server-side: Anthropic routes the curated context to Opus 4.6, which returns a plan, a correction or a stop signal. Opus 4.6 runs no search and executes no code here, because the advisor never calls tools, and it produces no user-facing output.

Sonnet 4.6 then resumes with that guidance. The model handoff takes place inside a single `/v1/messages` request, so the developer makes no extra round-trips and does no context management for it.